Precedence among Claude Tag domain entries (host allow and block rules) and credentials has two parts. When several match one request, a channel's Bundles come ahead of its workspace's Bundles. Within the same level, a block entry wins. As a result, a Bundle attached to a channel can allow a host that the workspace's Bundle blocks, so check every Bundle if the host must stay blocked everywhere. The Claude Tag API is a beta for Claude Enterprise organizations.